**I'm wiring Claude into a Java app and would love a small end-to-end picture. How do I describe a tool, attach it, and see the messages as they come?**

Use the Java SDK's tool runner (beta), which executes tools when Claude calls them. Annotate an input class with `@JsonClassDescription` and its fields with `@JsonPropertyDescription`, then pass the class and a lambda to `BetaRunnableTool.of`. Add the tool with `.addTool()` on the `MessageCreateParams` given to `toolRunner`, and iterate the resulting `BetaToolRunner`.

```java
@JsonClassDescription("Search documents for relevant information")
static class SearchDocuments {
    @JsonPropertyDescription("Search query")
    public String query;
}

BetaRunnableTool searchDocuments = BetaRunnableTool.of(SearchDocuments.class, input ->
    BetaToolResultBlockParam.Content.ofBlocks(List.of(
        BetaToolResultBlockParam.Content.Block.ofText(
            BetaTextBlockParam.builder().text("...").build()))));

void main() {
    AnthropicClient client = AnthropicOkHttpClient.fromEnv();

    BetaToolRunner runner = client.beta()
        .messages()
        .toolRunner(MessageCreateParams.builder()
            .model(Model.CLAUDE_OPUS_5_6)
            .maxTokens(1024)
            .addUserMessage("Search for information about the climate of San Francisco")
            .addTool(searchDocuments)
            .build());

    for (BetaMessage message : runner) {
        IO.println(message);
    }
}
```